**Finding out when a long session was summarized**

Lena tutors apprentices with a coding assistant built on Claude Managed Agents. After an all-day session, she wants to know whether the conversation was condensed along the way, and at what time.

The session history has a marker for this. An `agent.thread_context_compacted` event indicates that context compaction, meaning summarization, occurred during the session. She can pull only those markers from the Claude API's beta List Events endpoint:

```
GET /v1/sessions/{session_id}/events?types[]=agent.thread_context_compacted
```

The event is small. Apart from `type`, its only fields are `id` and `processed_at`, the timestamp when compaction was processed. It has no field holding the summary text, so Lena can learn that compaction happened and when, and place that moment on her timeline, but she cannot read the summary from this event.